**Q: We hand designs to engineers across a bunch of tools. Does Anthropic have an example skill for that kind of thing?**

Anthropic's "The Complete Guide to Building Skills for Claude" uses a design-to-development handoff as its sample of multi-MCP coordination, the pattern for workflows that span multiple services. Each of four phases uses a different service's MCP connection:

1. **Design export (Figma MCP):** export design assets, generate design specifications, and create an asset manifest.
2. **Asset storage (Drive MCP):** create a project folder, upload all assets, and generate shareable links.
3. **Task creation (Linear MCP):** create development tasks, attach the asset links, and assign them to the engineering team.
4. **Notification (Slack MCP):** post a handoff summary to #engineering, including asset links and task references.